The ID `claude-haiku-5-5` selects Claude Haiku 5.5 in the `model` field of a Messages API request:

```json
{
  "model": "claude-haiku-5-5",
  "max_tokens": 16000,
  "messages": [{ "role": "user", "content": "..." }]
}
```

It takes the place of `claude-3-5-haiku-20241022` (Claude Haiku 3.5), of that model's alias `claude-3-5-haiku-latest`, and of `claude-3-haiku-20240307` (Claude Haiku 3). On Amazon Bedrock, use the Claude Haiku 5.5 ID for that platform. The ID swap is only one of the migration changes.